"Do I have to write the code that calls the search tool, feeds the results back and remembers the conversation?" asks a front-end developer who has been handed a chat project and has little back-end experience. In the Chat SDK × Claude Managed Agents quickstart, found at `managed-agents/chat-sdk` in the anthropics/claude-quickstarts repository, that work is not his to build.

Claude Managed Agents, agents that Anthropic runs for the developer, is the agent behind the chat, and it runs all server-side. It covers four things: the tool loop, the sandboxed web research, the session state, and optional memory stores. Vercel's Chat SDK handles the chat surface in front of it. Each conversation has one persistent Managed Agents session, and that session does the research and produces the reply shown in the browser.